**Link to an example of an image-cropping tool definition for Claude?**

*First time defining a tool, and I'd rather copy something that runs than guess.*

Use the crop tool recipe, which contains a working definition:

https://platform.claude.com/cookbook/multimodal-crop-tool

A crop tool returns a chosen region of an image, cropped and enlarged, so that Claude Fable 5.1 can examine specific details in more depth. It suits complex visual inputs such as dense charts, and it's the option to pick when running a container is too much overhead. Keep its limit in mind: the tool alone helps, while the full vision benefit comes from running Claude Fable 5.1 as an agent with a container that holds the raw images or videos and libraries such as PIL and OpenCV.